A bookkeeping assistant for freelancers calls an exchange-rate tool through the Claude API. Right after the tool runs, the follow-up request comes back as a 400 `invalid_request_error` containing this text:

```
`thinking` or `redacted_thinking` blocks in the latest assistant message cannot be modified
```

The developer first suspects the exchange-rate data, but the message points elsewhere. After a tool call, this error means that the application changed Claude's thinking blocks before returning them. In this app, a storage layer saves each reply to a database, trims whitespace from text fields and rebuilds the message on the way out.

The repair has two steps. First, send the entire assistant message back unchanged, as it arrived from the API. Second, append the `tool_result`, which is the block holding the exchange rates that the tool produced.